**Can I use color on the worksheets that Claude makes with the k12-lesson-differentiation skill, or do they have to be grayscale?**

Color is allowed, but nothing on the page may depend on it. The `claude-artifact.md` rendering file of the `k12-lesson-differentiation` skill, in the GitHub repository anthropics/k12-teacher-skills, tells Claude that the pages it lays out on a Design canvas will be printed in black and white and often photocopied. A color-coded instruction that only makes sense in color would therefore break the rule. The file also requires every page's background to be plain white (#ffffff) and tells Claude to keep a print margin on each page.